**A bug report says the API rejects a certain parameter, and I'd like to put that in a doc comment in anthropic-sdk-ruby. Is the report enough to go on?**

No. The CLAUDE.md contributor guide for the Anthropic Ruby SDK counts unverified claims about the API as a common mistake. Any doc comment, error message or PR text that says something like "the API rejects X" or "model Y requires Z" should be checked against the official Claude API docs. A third-party page or a bug report doesn't count as verification, so look the behavior up in the official documentation before writing the comment.